A developer on a research team's tooling desk is reviewing a script that Claude generated for a company profile. He wants a checklist of which building blocks should appear in it and which library they rely on.

The tear-sheet skill in the partner-built S&P Global plugin (anthropics/financial-services on GitHub) supplies exactly five component functions, all built on the `docx` Node library:

```javascript
const docx = require("docx");

createHeaderBanner(companyName, leftFields, rightFields)
createSectionHeader(text)
createTable(headers, rows, options)
createBulletList(items, style)
createFooter(date)
```

Each covers one part of the Word document: the top banner with its key facts, section titles, tables, bullet lists and the page footer. The skill requires Claude to copy these functions into the generated script and call them instead of writing custom styling code, so his review can confirm that these five names do the formatting work.